Your own machine, CI or servers are the destination for Claude API calls that fit no more specific replacement, meaning those not handled by a custom tool or multiagent orchestration. Calls that save vault credentials fall in this group. One type in the Claude Managed Agents (beta) migration out of `limited` sandboxes has its own instruction: if the calls come from a self-hosted worker, run that worker on infrastructure you operate.